A radio station's automation has Claude operate desktop scheduling software through the `computer_20251124` beta tool. The engineer hears that a non-beta version exists and wonders whether swapping one name is enough.

It is not. On August 19, 2026, the computer use tool left beta on the Claude API as the `computer_toolset_20260801` toolset. It needed no beta header, supported batch actions (several actions in one turn), had `zoom` enabled by default, and allowed per-member configuration through `configs`. Upgrading from `computer_20251124` changed both the request shape and the tool handling, so the engineer has to revise how requests are built and how the station's code handles tool calls.

Earlier beta versions remained available, which leaves room to plan the migration. The toolset was available for Claude Fable 5, Claude Mythos 5, Claude Opus 5, Claude Sonnet 5, and Claude Opus 4.8.